So that IDEs display a constructor's arguments, the Anthropic SDK for Python documents them in the docstring of `__init__`, and it accepts the duplication when the class docstring already says the same thing. Attributes with an unclear purpose are explained too: a lock or a completion flag has a brief `"""` docstring directly below it that states its job. All such text is written as plain, complete sentences. These three conventions are set out under comments and docstrings in the repository's contributor guide, `CLAUDE.md`.